**Q: Advantage Solutions tested Claude with a small group before a wide rollout, right? How small?**

That's right. Advantage Solutions validated Claude through an executive-led pilot of 150 people before scaling to thousands of users across the company. A growing network of business unit champions emerged across the pilot; these are employees who build Claude solutions for their own functions. Anthropic's case study reports that the North American retail services company activated more than 50 such champions, working across finance, retail merchandising and other functions. The product being scaled from the 150-person pilot to thousands of users was Claude Enterprise.